**Q: I got halfway through setting up Claude Tag and have to run to a meeting. If I close the tab, do I lose everything?**

That depends on what you've done so far. If you've already paired your Slack workspace, come back to `claude.ai/admin-settings/claude-tag` and click **Resume setup**, which continues from the next step.

The launch step is the exception. That's the final step, where you add Claude to Slack channels and turn Claude Tag on, and your choices there aren't saved until you click **Launch Claude Tag**. If you select channels and leave without clicking that button, expect to make those selections again. Claude Tag setup is run by an Owner of a Claude organization on a Team or Enterprise plan.